One level lower than before is what a Messages API request gets after it moves from Claude Opus 5, or an earlier Opus model, to Claude Opus 5.5 without stating how many tokens to spend. The older models default to `high` and Claude Opus 5.5 defaults to `medium`. Treat `medium` as the first candidate, compare it with other levels among the five on real tasks, and avoid carrying old settings across. The omitted field is `effort`, or `Effort` in C# and Go.